An assistant meant to handle whatever comes up might seem to call for web access, yet in Claude Managed Agents a broad or undefined job keeps the web tools off. The test is whether the stated job requires the web; only then is `enabled` set to `true`. Otherwise the agent's `agent_toolset_20260401` entry, written in TypeScript, includes `configs: [{ name: "web_fetch", enabled: false }, { name: "web_search", enabled: false }]`, which disables both `web_fetch` and `web_search`.